**The MCP Skills extension**

The Skills extension is an extension to MCP (the Model Context Protocol) that defines how servers list and deliver skills. Implementing it is how a server you build serves skills to Claude Code, next to the tools it already offers. The Claude Code feature that uses these skills is Skills over MCP, which needs Claude Code v2.1.331 or later, or v2.1.347 or later for skills from claude.ai connectors.